**Resumed self-hosted sessions and repositories added later**

A repository that joined a Claude Code self-hosted session after it started is first cloned by Claude, but the handling changes on resume. At that point the runner's `checkout` lifecycle hook, which operators use to clone a session's repositories, is run for the added repository as well. A hook written on the assumption that it always gets a ref needs adjusting, because in this case `CLAUDE_RUNNER_REPO_REF` arrives empty. The behavior applies to self-hosted environments, a public beta for Team and Enterprise plans.